A wedding planner named Oksana builds proposal decks and passes them to florists and photographers. When a photographer drops out of a job, she wants to see who has been given the proposal and take that person off.

Oksana makes her decks with Brightdeck, a plugin in the Claude marketplace for creating presentations inside Claude. Among its tools, the named actions that it provides in Claude, four deal with sharing and permissions:

```
deck_share_presentation
deck_get_share_link
deck_list_permissions
deck_revoke_permission
```

Their names map onto her tasks. Sharing a proposal corresponds to `deck_share_presentation`, and getting a link to send corresponds to `deck_get_share_link`. For the photographer who left, the relevant pair is `deck_list_permissions`, named for listing permissions, and `deck_revoke_permission`, named for withdrawing one.